A freelance developer has two clients. A language school just wants a complete call screen on one page. An auction house wants the chat in a sidebar, the bidder list under the lot photos and the buttons at the bottom.

The Zoom Video SDK UI Toolkit has two UI modes, one for each need. Composite Mode, which the Zoom plugin's pre-built video UI guide calls the easiest, delivers the full video interface from a single call:

```javascript
uitoolkit.joinSession(container, config);
```

Component Mode is for custom layouts. The developer still joins the session, then shows individual pieces in containers of their choosing:

```javascript
uitoolkit.joinSession(container, config);
uitoolkit.showControlsComponent(controlsContainer);
uitoolkit.showChatComponent(chatContainer);
uitoolkit.showUsersComponent(usersContainer);
```

The language school gets Composite Mode. The auction house gets Component Mode, with controls, chat and the user list each placed in its own part of the page.